"Nobody is using the new containers until I switch over, right?" A furniture maker's developer asks this while updating the link that lets sales staff query timber stock through Claude. He treats the second set of containers as a private staging copy.

That assumption is wrong for the no-gap Docker Compose change to an MCP tunnel in Claude Enterprise. The method runs two Compose projects side by side on one host. From the moment the new project's tunnel client connects, either project, old or new, can take a member's call. A salesperson's stock question may therefore reach the edited configuration while he is still testing.

The procedure has him confirm `mcp-proxy listening` in the new proxy's log before starting that tunnel client. If a check fails, he removes the new project with `docker compose -p "${NEW:?}" down`, where `NEW` holds its name, and fixes or reverts the edit immediately.